Which building blocks should the agent use? What should its tools look like? How will context and spending be kept under control when it runs for a long time? A developer who starts an agent on the Claude API has to answer all three. In the vocabulary of agent design, these are the choice of primitives, the design of the tool surface (the tools offered to Claude and their shape), and the management of context and cost over long runs.